A developer on a recipe-planning app wrote an alert that fires when her Amazon S3 bucket's Admin API `status.type` changes. The Claude Console now shows **Failed last check**, yet the type still reads `active` and the alert stayed silent.

The alert watches the wrong field. For customer-owned storage under Enterprise Frontier Safeguards (EFS, in beta), `status.type` describes the lifecycle stage. Check results are reported separately. When the type is `available`, `active`, or `draining`, `status` carries two more fields:

- `healthy` says whether the bucket passed its most recent check.
- `last_checked_at` says when that check ran.

For `available` and `active` buckets, the Console displays **Failed last check** when `healthy` is `false`. Her alert should test `healthy` and report `last_checked_at` alongside it. She shouldn't depend on those fields alone, since a daily check with no result leaves both unchanged.